**`git config --system --show-origin --list` on Windows**

This command, run in the user's terminal on the device, lists the system-level settings of the first `git` on the user's `PATH`, each with the path of the file that holds it:

```powershell
git config --system --show-origin --list
```

It helps on a Windows device with more than one git installation. Claude Desktop on 3P runs that first `git` to clone a git plugin marketplace, the clone reads system-level configuration, and every installation reads its own system-level file.